A head of finance is willing to let his team adjust TRES Finance configuration from Claude Code, but he asks whether a change could go through before a person has agreed to it.

The tres-settings-management skill in the TRES Finance plugin requires explicit approval for every mutation, the GraphQL operation that writes a change. It tells Claude to follow four steps. First, show a clear summary table with the columns Setting, Current Value and New Value. Second, ask explicitly, "Shall I apply these changes to {orgName}?", with the organization's name filled in. Third, proceed only after the user confirms. Fourth, after execution, show the confirmed result from the mutation response.

A mutation such as this one returns the value used in that last step:

```graphql
mutation {
  setOrganizationSettings(
    costBasisStrategy: FIFO
  ) {
    organizationSettings {
      costBasisStrategy
    }
  }
}
```